A developer at an event-ticketing company wrote a tight exception to her AWS organization policy so that Anthropic can reach one bucket. Her manager asks whether the tight version is known to work.

The answer is that it should, but it is unconfirmed. She is setting up customer-owned storage on Amazon S3, which Enterprise Frontier Safeguards (EFS, in beta on Claude Platform) uses to keep Sealed Safety Data in the company's own cloud account. A narrow exception has to allow `sts:AssumeRole` and `sts:SetSourceIdentity` from Anthropic's IAM roles whose names start with `anthropic-storage-broker-` or `anthropic-review-broker-`. Allowing those two calls should be enough. However, Anthropic has seen **Test setup**, the check in the Claude Console's **Connect storage** dialog, pass only with the account-wide exception. If her test fails, an organization policy that refuses Anthropic is a possible cause.